**I've already got an HTML page sitting in my Claude chat and I like it as it is. Can WeInc just host that one instead of building something new?**

It can, and the WeInc plugin for Claude has a component for this case: `put-page-online`. It is meant for when a page, an artifact or HTML is already in the chat and you say something like "put this online", "publish this page", "host this" or "give me a link to share this". According to WeInc's marketplace listing, it saves "that exact page" to WeInc. That makes it different from the plugin's `make-website` component, which builds a site when you ask for a website.